The `anthropic-beta` header has to travel with a Claude prompt cache keep-alive request whenever the original request carried it. A keep-alive replays the previous request with `max_tokens` set to 0 to refresh the 5-minute cache, and it must re-send the original headers together with the body. If that header is left off, the Claude API rejects any beta-gated fields in the replayed body.